**Q: RRF formula?**

Reciprocal Rank Fusion (RRF), as given in Claude Academy's "Claude with Amazon Bedrock" course for merging search results in a hybrid RAG pipeline, scores each document like this:

```
RRF_score(d) = Σ(1 / (k + rank_i(d)))
```

Here `d` is a document, `rank_i(d)` is the rank of that document in the i-th ranking system, and `k` is a constant. You compute one term per ranking system and add the terms together. With a vector index and a BM25 keyword index, the sum has two terms. For example, with k set to 1, a chunk ranked first by vector search and second by BM25 gets 1.0/(1+1) + 1.0/(1+2) = 0.833.